**Q: Our drug has already been given to people in earlier trials. Where does that history go in a protocol from Anthropic's skill, and what gets included?**

It goes in Prior Clinical Experience, the fifth part of the Drug Background in the clinical-trial-protocol skill of Anthropic's healthcare plugin. Four things are covered:

- Phase 1 studies: first-in-human, dose escalation, MTD (maximum tolerated dose) or RP2D (recommended Phase 2 dose), safety profile and PK/PD (pharmacokinetics/pharmacodynamics)
- Phase 2 studies, if any: indications studied, efficacy signals and safety in the target population
- Approved indications, if any: countries, dosing and marketed experience
- Investigational use in other indications: ongoing trials, listed by NCT number (the ClinicalTrials.gov identifier) from the skill's Step 1 research